A product manager is puzzled. His engineers adopted AI coding tools and now draft features in far less time, yet releases aren't arriving much sooner. He wants to know where the time is going.

Allis Yao, co-founder of the Claude-powered code review platform cubic, gave her diagnosis in Anthropic's case study on the company. "Code review became the biggest bottleneck for engineering teams," she said. Yao, who previously led engineering teams at Instagram and Meta, explained the change this way: "Before it was always about how quickly you could write a feature. Now, with autogenerated code, the focus shifts to quality—ensuring the architecture is sound, the code is bug-free, and it actually does what you intended."

On her account, the manager should look at the checking stage and its three questions: sound architecture, absence of bugs, and a match with intent.